A ski resort has Claude Managed Agents compile its snow report at dawn through a scheduled deployment, which is a setup whose runs create agent sessions on a schedule. To find out whether the job launched, the developer currently sets a phone alarm and looks for a new session by hand.

Three webhooks replace the alarm. `deployment_run.started` arrives when a scheduled run begins. It is paired with `deployment_run.succeeded` if the run created its session, or `deployment_run.failed` if it did not. Register an HTTPS endpoint in the Console under Manage → Webhooks and subscribe it to all three types, because an endpoint receives only the types it is subscribed to.

These events come from scheduled runs alone. If the developer starts a run manually after a midday snowfall, no `deployment_run.*` event is emitted for it, so silence in that case says nothing about the endpoint's health.